Facing a build with a lot of unresolved design choices, one Claude Code team engineer wanted them all in a single place with a description, diagram, example and evidence-backed recommendation from Claude for each. After sending back selections the following morning, a couple of which went against Claude's advice, the engineer let Claude begin work in the repo. The layout proved good enough that Claude was asked to keep it as a rerunnable skill. "How the Claude Code team uses Artifacts" calls this a design-decisions artifact.